Every request from an auction-house cataloguing tool comes back refused with a complaint about extra inputs. The tool describes lots in a few lines and is meant to answer without reasoning first. It routes furniture to Claude Opus 5 and paintings to Claude Sonnet 5.5.

The message `thinking.{type}.{field}: Extra inputs are not permitted` is a 400 `invalid_request_error` from the Claude API. It appears when a `thinking` object that turns thinking off also carries `display`, `budget_tokens` or `block_binding`. The cure is to leave nothing in the object but `type`.

For Claude Opus 5:

```json
{"type": "disabled"}
```

For Claude Sonnet 5.5, which takes `"between_tools"` in place of `"disabled"`:

```json
{"type": "between_tools"}
```

Both models accept these values only at `high` effort or lower.